A storage table for Claude Compliance API Activity Feed records can fix six columns and keep the rest flexible. The fixed ones are `type`, `actor`, `id`, the RFC 3339 timestamp `created_at`, and the pair `organization_id` and `organization_uuid`. That pair must allow `null`, because account-level activities and other events belong to no organization, and on a copy of an activity it points to the receiving organization. The flexible part holds type-specific fields, such as `claude_file_id` for file events or `claude_chat_id` for a `claude_chat_created` event. Together these make up the Activity object.